**`--allowedTools`**

`--allowedTools` is a Claude Code flag that lets Claude call a named tool without stopping to ask you. For a tool from an MCP server, supply the name in the form `mcp__<server>__<tool>`. This single-prompt run allows `roll_dice` on the server registered as `quickstart`:

```bash
claude -p "Roll three 20-sided dice using the quickstart server and tell me each roll and the total." \
  --allowedTools "mcp__quickstart__roll_dice"
```

In an interactive `claude` session without the flag, Claude Code requests your permission before it calls the MCP tool.